**What's the minimum I have to put in the request body to register our bucket with the Claude API, and which clouds can it be on?**

One field is required in a Create External Storage request (`POST /v1/organizations/external_storage`, beta, sent with `anthropic-beta: efs-2026-10-01`): `provider_config`, which describes the bucket. It has two possible shapes, selected by its `type`. Use `"aws"` for an Amazon S3 bucket and `"gcp"` for a Google Cloud Storage bucket.

Two more top-level fields are optional: `display_name`, a human-friendly name, and `user_profile_id`, which binds the storage to a user profile and can't be changed later. Here is an S3 body with a name added:

```json
{
  "provider_config": {
    "type": "aws",
    "account_id": "111122223333",
    "bucket_name": "acme-safety-retention",
    "region": "us-east-1"
  },
  "display_name": "Acme retention bucket"
}
```